**I listed a Plugin's installation settings and only got group entries back. Shouldn't there always be an organization-wide one? Is something broken?**

Nothing is broken. In the Plugins API for Claude Enterprise organizations, `GET /v1/organizations/plugins/{plugin_id}/installation_settings` returns two kinds of entries: the Plugin's own organization-wide setting and each RBAC Group's own setting. The organization-wide entry is absent while the Plugin inherits its marketplace's default, so a list made up only of RBAC Group entries is a normal result for such a Plugin. Also check whether your request filtered with `target_type=rbac_group`, which returns only group settings, and whether `next_page` holds a token pointing to more results.